Porting a Claude API integration from one language to another changes how the bash tool is declared. Code in Python, TypeScript or Ruby, and requests sent with cURL, pass the plain object `{"type": "bash_20250124", "name": "bash"}`. A port to C# replaces that object with `Tools = [new ToolBash20250124()]`, using the namespace `Anthropic.Models.Messages`. A port to Java replaces it with `.addTool(ToolBash20250124.builder().build())`, importing from the package `com.anthropic.models.messages`. Both typed versions rely on a class named `ToolBash20250124`.